**Reading a certificate's dates, including the empty ones**

A systems administrator named Ingrid is writing a script that reminds her team when a tunnel's CA certificate is getting old. Two of the date fields she gets back are empty, and she is unsure whether that signals a fault.

Those nulls have defined meanings in the `anthropic_beta_tunnel_certificate` data source of the Anthropic Terraform provider (public beta). Its three timestamps are read-only RFC 3339 datetime strings:

- `created_at` indicates when the certificate was registered.
- `expires_at` indicates when the certificate expires, or is `null` if it does not expire.
- `archived_at` indicates when the certificate was archived, and is null if it is still in the trusted set.

So a certificate with both `expires_at` and `archived_at` null has no expiry and remains in the trusted set. Ingrid's script should parse the values as RFC 3339 and check for null before comparing `expires_at` with today's date.